Malik freelances for several clients and keeps each one's project in a separate folder. He often runs Claude Code in `bypassPermissions` mode to avoid prompts, but he wants Claude's reading confined to the project at hand.

Claude Code v2.1.257 or later offers `permissions.blockReadsOutsideWorkingDirectories` for this. It makes Claude's file tools refuse reads outside the working directories in every permission mode, `bypassPermissions` included.

```json
{
  "permissions": {
    "blockReadsOutsideWorkingDirectories": true
  }
}
```

With the block on, Claude Code denies `Read`, `Grep`, `Glob` and `LSP` calls on outside paths. It also tells Claude to ask Malik to add the directory with `/add-dir`, so he decides when a second folder joins the session.

Shell commands are a separate matter. Claude Code doesn't refuse them the same way, so Malik shouldn't treat this setting as a flat ban on every command that reads elsewhere.